Claude Opus 5.5, Opus 5, Opus 4.8, Sonnet 5.5, Sonnet 5 and Haiku 5.5 have the computer use tool available, not in beta, on every listed platform. The tool lets Claude control a desktop with screenshots, mouse and keyboard through the Messages API. The platforms are the Claude API, Google Cloud (Anthropic managed and Google managed), Microsoft Foundry (hosted on Anthropic and hosted on Azure), Amazon Bedrock, Amazon Bedrock (bedrock-runtime) and Claude Platform on AWS. Claude Opus 5.5 on the Claude API accepts only the `computer_toolset_20260801` toolset and returns a 400 error for earlier tool versions.